**What does the Compute Engine plugin give Claude for storage, and can it show me what hardware and images are out there to pick from?**

For disks, the Google Compute Engine MCP server on the Claude marketplace provides `list_disks`, `get_disk_basic_info` and `get_disk_performance_config`, which cover listing disks, a disk's basic information and its performance configuration. For the options you can choose among, it has three resource-listing tools: `list_accelerator_types` for accelerator types, `list_machine_types` for machine types and `list_images` for images. A related tool, `list_instance_attached_disks`, lists the disks attached to an instance.